**Q: I'm sure my credentials are fine, yet Claude Code background and cloud sessions sometimes die with "Could not resolve authentication method." Could this really be a bug and not my setup?**

It could, if you're on an older build. Before Claude Code v2.1.174, a background session handed to an idle worker that had been pre-initialized could hit this error even though valid credentials were configured. Cloud sessions could fail the same way before v2.1.176, when a session sat idle before it was claimed. Upgrading to v2.1.176 or later covers both cases, so make that your first step when the error appears in a background or cloud session and your credentials are already in place.